**Append per case, not at the end**

A runner that buffers all eval output and saves it only when the run finishes loses everything if the process dies midway. For `/claude-api hillclimb`, the round-by-round improvement loop for Claude-powered apps, the runner should instead add a JSON line to disk whenever a case finishes. Each line covers one repetition of one case, and the file that accumulates them is `results.jsonl`.